**Filters and row actions on the Inventory tab**

The Inventory tab of Claude's Organization settings > Plugins & skills (Team and Enterprise plans) supports search by name and three filters. Source narrows the list to Your organization, Organization library, or a specific marketplace. Audience filters by who can use an item, and Type separates skills from plugins. Skills that the organization manages are listed under Organization library. A menu button at the end of each row opens details and files, version history, and controls for default and group access. Files are not shown for skills and plugins that users created.